**Why some project settings are ignored in a new Claude Code session**

A Claude Code session sometimes honors certain parts of a project's configuration and skips others. Two situations commonly produce this. You may have launched `claude -p` or the SDK in a repository you never approved, or in a non-repository folder you never approved directly. Or you may have opened an interactive terminal session in a subdirectory, outside git, where only the parent folder was approved. In both, the missing piece is workspace trust, the acceptance Claude Code records for a project before it loads the full configuration.